Adding up the rows for one tag value can miss some of what tagged chats and sessions cost. A share of every claude.ai Research run is left without a value even when its chat is tagged, and so is usage that the app sent without the tag. The same goes for usage inside a project with no value for the tag, whatever the chat or session carried before it was moved in. The beta Usage and Cost Analytics API on Claude Platform reports all of this with `tags.claude_apps` set to `null`.